**We've turned on IP allowlisting for our Claude Platform org. Is that enough for key security, or should we do more?**

Do more. The IP allowlist (beta) controls the places a key can be used from, and it puts no limit on how long the key stays valid. In a Claude Platform organization you have two ways to add a time limit. One is to give your keys a short key expiration. The other is to move to Workload Identity Federation, where short-lived tokens take the place of keys. Either step is safer than relying on the allowlist by itself.